Per-user logic in a verdict server needs a key that doesn't change from one request to the next. A tagged value like `user_01AbCdEfGhIjKlMnOpQrStUv` serves that purpose, being stable for the same account, though it may arrive as null, as may the email address and group list.

```json
{"type": "user", "id": "user_01AbCdEfGhIjKlMnOpQrStUv", "email_address": "alice@example.com", "groups": [{ "name": "Finance" }]}
```

This shape is `actor` in the prompt frame of Inference hooks (Claude Enterprise only). It is discriminated on `type`, so an AI security server should be ready for new values there.